**Same link, different document**

A report referenced by URL in the first message of a Claude Opus 5.6 conversation is revised on its server, while the app keeps sending the identical link. Thinking blocks that follow that message are judged by the document the API retrieved, not by the link text, so a constant URL doesn't keep them valid. An MCP server's tool list is likewise judged by what was retrieved, on the Claude API. These are the prefix check's exceptions to comparing what was sent.